# Design note: what Claude Code does with the prompt when dictation ends early

Voice dictation in the Claude Code CLI treats an interruption differently from a cancel.

**Interruptions keep the words.** In tap mode (one tap of `Space` starts recording, another sends), several events end a recording, and the footer names each one. Two concern what dictation depends on. `dictation stopped: lost the connection` appears when the connection to the transcription service closes or can't be reopened after a failure. `dictation stopped: lost the microphone` appears when the recording program, SoX or `arecord` for example, exits or can't start. Two concern the interface. `dictation stopped: the prompt lost focus` follows the opening of the transcript viewer or of a panel like the model picker. `dictation stopped: the terminal detached` follows the last remaining terminal detaching from a background session.

Words from a recording that stopped by itself can be extended as long as they are unedited: move the cursor to their end and tap `Space`. The closing tap sends the whole text if three or more words were added.

**Cancels discard the words.** `Esc` or `Ctrl+C`, pressed with no panel, question, or permission prompt open, turns off the microphone, drops the transcript, and restores the prompt's pre-recording content. At the prompt, both keys also work while a finished recording's transcript is processing. A prompt you edited or submitted during recording or processing is left as is.

**A cancelling press has one effect.** `Esc` doesn't interrupt Claude's response, and `Ctrl+C` neither clears the prompt nor counts as the first of the two presses that exit Claude Code.